A chief financial officer sees a $50,000 jump in cloud spending. His billing tool confirms the amount, yet nobody can say whether a feature launch or a surge of customers caused it.

Anthropic's case study of Pelanor, a company whose cloud cost platform uses Claude, describes this problem by calling enterprise cloud costs a black box. Companies spend millions on shared Kubernetes clusters, databases and AI workloads, but they can't tell which teams, products or customers drive the costs. Traditional FinOps tools, the usual software for tracking cloud spending, show only billing summaries and can't link a spike to its cause. The case study says this leaves finance teams budgeting blind, engineers deploying code without knowing its cost impact, and executives unable to tie infrastructure spending to business outcomes. Pelanor's response is to map costs to business activities.